**Showing just the folder name in Claude Code's status line**

A status line script can display the name of the current folder instead of its whole path by keeping only the final segment. Python does it with `os.path.basename`, Node.js with `path.basename`, and Bash with the expansion `${DIR##*/}` on a variable holding the path. In all three languages, the path is read from `workspace.current_dir` in the JSON that Claude Code sends on stdin.

```python
import json, sys, os
data = json.load(sys.stdin)
directory = os.path.basename(data['workspace']['current_dir'])
```

```javascript
const path = require('path');
// data is the parsed JSON from stdin
const dir = path.basename(data.workspace.current_dir);
```